One query in the Rust client of the Model Context Protocol (MCP) client tutorial can take several rounds: Claude requests a tool, the client returns the result, and another request goes out. To let Claude continue using the MCP server's tools in each of those rounds, the client includes the tool list with every Messages API request. It does so in `request_model`, by setting `tools: &self.tools` each time it builds a `MessagesRequest`.

```rust
let request = MessagesRequest {
    model: MODEL_ANTHROPIC,
    max_tokens: MAX_TOKENS,
    messages,
    tools: &self.tools,
};
```